**I'm new to Claude Code. When I open it there's a line under the banner about an allow rule and "any option at its \*". What is that, and how do I find the rule?**

You're seeing the short form of the wildcard-before-command warning, which interactive sessions show below the startup banner from v2.1.305 on:

```text
⚠ Allow rule Bash(git -C * status *) allows any option at its * · use an exact value
```

It means that a `Bash` allow rule has a `*` ahead of the word that determines the command, so inserted options are approved too. The full warning text goes to the debug log. To learn where the rule is defined, run `/permissions` in the session and select the rule. Then narrow it, for example to `Bash(git status *)`.